**Where the difficulty in an evaluation system lies**

Grading logic that can judge whether outputs are correct, along with prompt optimization, accounts for the complexity of an AI evaluation system. The basic orchestration is small: take test cases, merge them with a template, get responses from Claude and collect the results. According to Claude Academy's "Claude with Amazon Bedrock" course, most AI evaluation systems rest on that same simple base, which its Python example implements as three functions named `run_prompt`, `run_test_case` and `run_eval`.